**A commit on the default branch that nothing reviewed**

Late on a Friday, a backend developer fixed a typo in a config file and pushed it straight to the default branch from his laptop. On Monday the repository's administrator, Hana, looks for the approval record and finds none, although the team has careful rules about who signs off on that folder.

Claude Approvals works on pull requests: it adds a check to the GitHub pull requests that it evaluates and reports who has to approve them under the repository's policy file. A push directly to the default branch gets no check, so the policy never came into play for Friday's commit.

The fix is in GitHub. Hana should require pull requests on the default branch. She should also make **Claude Approvals** a required check, since it blocks a merge only where GitHub requires it.